**Checklist before deleting a box created from Claude Desktop?**

*Made via `sshHostCommands`. What should users do first?*

Each user takes four steps so that Claude Desktop stops connecting to the machine automatically:

1. In the sidebar, archive every session whose details panel lists the machine's host, and keep those sessions archived.
2. If it's the newest machine that the `sshHostCommands` entry created, make another machine or remove the entry. An administrator removes an entry that they deployed.
3. Delete any SSH connection to the machine that is left in Desktop, or remove that connection's `sshConfigs` entry, the setting that defines saved connections.
4. Quit Desktop and open it again, which closes its connection to the machine.

Delete the machine with your tool afterward.